**Q: Which Claude for Government setting controls whether Claude can use the terminal in the Code tab? A developer says Claude can't run anything there.**

That's **Terminal panel tools**, under Integrations. Claude for Government release 2026.10.07.1 added it. The setting lets Claude run commands in the Terminal panel of Claude Desktop's Code tab and open, list or stop the panel's tabs. It is on by default, but it is off while Shell commands is off. For your developer, check both places: someone may have turned off **Terminal panel tools** itself, or Shell commands may be off, which turns it off too.